**"Consent required" on the credential helper keys in Claude Desktop on 3P**

"Consent required" applies to six credential helper keys in Claude Desktop on 3P (third-party mode):

- `inferenceCredentialHelper`
- `inferenceCredentialHelperWindows`
- `inferenceCredentialHelperArgs`
- `inferenceCredentialHelperTtlSec`
- `inferenceCredentialHelperTimeoutSec`
- `inferenceCredentialHelperSilentRefreshEnabled`

For these keys, a value that a bootstrap server delivers applies only after the user approves it, unless machine-scoped device management set that server's address. The `trustBootstrapDelivery` key overrides that default. Approval is not needed for a value set in an MDM profile, the local configuration file or the Enterprise Admin Console.